**Why is `tiers` an empty object when I list user profiles through the Claude API? Does that mean none of my customers has a cyber tier?**

An empty `tiers` does not mean the tiers are inactive. For the Cyber Verification Program, a response reports either every tier in `programs.cyber.tiers` or none of them. The list of user profiles does not report them, so it shows `{}`.

When a response does report tiers, as retrieving the beta user profile normally does, every tier has a key whether or not it applies to that profile. You would then see `a` (Specialized Access), `b` (Red Team Access) and `c` (Defense Access), each with its status. Under `user-profiles-2026-09-04` and earlier beta headers, `programs` is absent altogether.